**Google Cloud has two Claude offerings: is structured outputs on both?**

*I also vaguely remember this feature being beta outside Anthropic's own API. Still true?*

It's on both, and its status is stable, not beta. Claude Models on Google Cloud supports structured outputs in its Anthropic managed form and its Google managed form. The full list of platforms where Claude structured outputs is stable is:

- Claude API
- Claude Platform on AWS
- Amazon Bedrock
- Amazon Bedrock (bedrock-runtime)
- Microsoft Foundry
- Claude Models on Google Cloud (Anthropic managed)
- Claude Models on Google Cloud (Google managed)

That makes seven entries, with Amazon Bedrock and its bedrock-runtime form listed separately.